**The Code with Claude 2026 Code of Conduct: Scope, Commitment and Enforcement**

Code with Claude 2026 is a conference held in San Francisco, London and Tokyo. Its Code of Conduct binds four groups: attendees, speakers, sponsors and volunteers must all agree to abide by it, and Anthropic enforces it throughout the conference. The document forms part of the Code with Claude Terms & Conditions, which supply the meaning of any capitalized term that the Code leaves undefined.

The Code commits the conference to a harassment-free and inclusive experience for everyone. That commitment holds regardless of gender, gender identity or expression, age, sexual orientation, disability or accessibility needs, physical appearance or body size, race, ethnicity, national origin, native language, religion or lack thereof, technology choices or professional background, career stage or level of experience, or any other personal characteristic. Sexual language and imagery are not appropriate in any conference context, including talks, workshops, social events and associated online channels.

Several listed behaviors concern how people treat one another. The Code calls unacceptable any offensive verbal or written comment related to those characteristics; lewd, sexually explicit or obscene language, gestures or imagery in public spaces; deliberate intimidation, stalking or following; harassing photography or recording without consent; sustained disruption of sessions, workshops or other activities; unwelcome physical contact or sexual attention; and clothing or behavior that is provocative, offensive or unsuitable for a professional environment.

Anyone asked to stop harassing behavior or a violation must stop immediately. Organizers may take any action they deem appropriate, up to and including a formal warning, removal without refund, or notifying and engaging local law enforcement. Anthropic reserves the right to remove any attendee, without refund, for violating either the Code of Conduct or the Conference Terms & Conditions.